Claude Code's `claude mcp login` command switches to printing an authorization URL, and prompting for the redirect URL, when it finds no local browser. You may want that same paste-based OAuth sign-in to a Model Context Protocol (MCP) server on a machine where a browser is detected. The paste step requires an interactive terminal either way. To force the URL prompt, add `--no-browser`:

```bash
claude mcp login sentry --no-browser
```